Grace trains new analysts at a real estate fund and is preparing a reference card. She wants to list, for each kind of deal document, which tools a Claude connector offers, and she hopes there is a pattern the trainees can remember.

CREparser Deal Review has one. Its Claude marketplace listing pairs a show tool with a validate tool for five document types:

```
om_show         om_validate
rentroll_show   rentroll_validate
t12_show        t12_validate
estoppel_show   estoppel_validate
cam_show        cam_validate
```

The prefixes correspond to offering memoranda (OMs), rent rolls, T12 operating statements, estoppel certificates and CAM (common area maintenance) reconciliations. The listing also includes `billing_validate`. Grace's card can therefore give the rule as the document prefix followed by `_show` or `_validate`, with `billing_validate` added on its own line.